`verdict` and `outcome` are optional fields on a finding in Claude Code's `ReportFindings` code-review tool (v2.1.196 or later). The TypeScript Agent SDK types them as:

```typescript
verdict?: "CONFIRMED" | "PLAUSIBLE";
outcome?: "fixed" | "skipped" | "no_change_needed";
```

`verdict` is set when a verify pass ran, and inline-only reviews leave it absent. `outcome` is set only when findings are re-reported after fixes have been applied.